**Q: Could someone show a full config where a Claude Managed Agents agent may use only agents I've named?**

This `multiagent` block turns off inline agents (unsaved ones defined on the fly) under both settings and names the permitted agents:

```json
{
  "multiagent": {
    "type": "multiagent_20261001",
    "subagents": {
      "type": "enabled",
      "inline_agents": { "type": "disabled" },
      "predefined_agents": ["agent_01J8XkN5uT3vHpLqRfWdY2", { "type": "self" }]
    },
    "workflows": {
      "type": "enabled",
      "inline_agents": { "type": "disabled" },
      "predefined_agents": [
        { "type": "agent", "id": "agent_01Lm4cV8yQ2tNs7XbKdR5h", "version": 2 }
      ]
    }
  }
}
```

The agent can delegate to one saved agent, given as a bare ID string, and to copies of itself through `self`. A workflow, the background program that runs many agents, can use version 2 of a different agent. Replace the IDs with your own. Managed Agents is in beta (header `managed-agents-2026-04-01`), and Amazon Bedrock doesn't accept this type.